IdP-managed is one of the Identity source choices on the Connect step of Managed authorization setup for a Claude connector (Enterprise-managed auth, Team and Enterprise plans). After selecting it, the admin confirms the identity provider connection. The admin then follows the setup guide to configure Enterprise-managed auth for that connector in the identity provider and to enable managed auth in the connector's own admin settings. Clicking "Run test" confirms that the connection works.